**Predict the effect: four missing lines in a manual MCP tunnel stack**

Each case removes one line from a working manual Docker Compose install of MCP tunnels on Claude Platform (research preview). Work out what is lost before reading the answer. In this stack `cloudflared` forwards incoming traffic to `mcp-proxy`, which routes it to your MCP servers.

**1. The cloudflared command loses `--url http://localhost:8080`.**
Every request gets a 503. The manual flow pushes no ingress rules, so this flag is the only forwarding target cloudflared has. The full command is `tunnel --no-autoupdate run --url http://localhost:8080`.

**2. The cloudflared service loses `network_mode: "service:mcp-proxy"`.**
That line places cloudflared in the proxy's network namespace. It is the reason `localhost:8080` in the cloudflared container reaches the proxy, whose config has `listen_addr: ":8080"`.

**3. `config/mcp-proxy.yaml` loses `tunnel_domain`.**
A required field is now absent. The proxy relies on it to cut the domain suffix off each hostname, and it then uses the leftover subdomain as a key in `routes`, a flat subdomain-to-URL map (never a list) such as `echo: http://hello-mcp:9000`.

**4. The certificate script loses its last line.**

```bash
openssl req -newkey rsa:2048 -nodes \
  -keyout data/tls.key -out /tmp/server.csr \
  -subj "/CN=${TUNNEL_DOMAIN}"
openssl x509 -req -in /tmp/server.csr \
  -CA data/ca.crt -CAkey data/ca.key -CAcreateserial \
  -out data/tls.crt -days 90 \
  -extfile data/tls.ext
chmod 644 data/tls.key
```

The first command creates the key and certificate signing request, and the second signs a 90-day server certificate with your CA. `chmod 644` sets the world-read bit. Lacking that bit, the proxy container, running as non-root UID 65532, cannot open the host-owned key on the bind mount.